A solar panel retailer's prototype chatbot greets people nicely but cannot say what the company's own warranty covers. The developer connected it to the Claude API with instructions about tone and never supplied the product sheets.

For a customer support chatbot on Claude Platform to provide product information, Claude must have the necessary information in its context, the material available to it during the conversation. Anthropic's car insurance example has the same requirement for explaining electric vehicle coverage. Meeting it might mean that a RAG integration is necessary. RAG, short for retrieval-augmented generation, retrieves relevant material and supplies it to the model for its answer. The retailer's developer therefore needs to get the warranty terms into Claude's context and decide whether retrieval is required. A Claude Platform cookbook guide on RAG is at https://platform.claude.com/cookbook/capabilities-retrieval-augmented-generation-guide.